# How to put a dropdown and a text field in a Claude Code mod's pane

A pane is a sidebar or framed region that a Claude Code mod draws through its `ui.render` hook. These steps build a small form in JavaScript. `Select` and `Input` are available in the terminal, the Desktop app, and VS Code.

1. Open the pane from a command with `$.ui.open({ id: 'order' })`.
2. Register a hook for panes, and return `next(e)` when `e.requestId` isn't your `id`, so the hook draws only in its own pane.
3. Give the `Select` an `options` list with one choice or more, each with a unique value, and an `onSelect(value)` callback.
4. Set `key` on both the `Select` and the `Input`, since each requires one.

```javascript
let size = 'sm'
let note = ''

on('ui.render', { component: 'Pane' }, async ($, e, next) => {
  if (e.requestId !== 'order') return next(e)
  const { Box, Select, Input } = $.ui.resolve(e)
  return Box({
    flexDirection: 'column',
    children: [
      Select({
        key: 'size',
        options: [{ value: 'sm', label: 'Small' }, { value: 'lg', label: 'Large' }],
        onSelect: (value) => { size = value },
      }),
      Input({ key: 'note', label: 'Note', value: '', onSubmit: (value) => { note = value } }),
    ],
  })
})
```

If you add a `Button`, a `label` prop or a single string child can act as its key. Your tests reach each control by its key.

Other installed mods can see this form's events. Claude Code fires `ui.select`, `ui.input`, or `ui.press` ahead of your callback, with the key in `e.element`. Another mod's hook for that event can read the typed note, alter it, or prevent your callback from running. The mods API doesn't let it press your buttons.